Some remote Model Context Protocol (MCP) servers require OAuth authentication, so a request to them needs an access token. In a Claude Messages API request that uses the beta MCP connector, that token travels inside the definition of the server it unlocks. The `mcp_toolset` entry in `tools` only names the server; the credential belongs to the matching object in `mcp_servers`, under the key `authorization_token`.

```json
{
  "mcp_servers": [
    {
      "type": "url",
      "url": "https://mcp.example1.com/sse",
      "name": "mcp-server-1",
      "authorization_token": "TOKEN1"
    }
  ],
  "tools": [
    { "type": "mcp_toolset", "mcp_server_name": "mcp-server-1" }
  ]
}
```